A deal-team associate sees that software flagged dozens of contracts and needs to know how many matter for this transaction. The Results table in the summary template of the ai-tool-handoff skill (corporate-legal plugin, Anthropic's claude-for-legal repository) narrows the number in three steps per clause type:

```markdown
| Clause type | Docs flagged | After judgment layer | Material |
|---|---|---|---|
| Change of control | [N] | [N actually triggered by deal structure] | [N above threshold] |
| Assignment | [N] | [N] | [N] |
```

The first count is documents flagged by Luminance or Kira. The second is what remains after the judgment layer, the step that asks whether a clause is triggered, which the tool can't do. The third is how many are material. For change of control, the second count is clauses actually triggered by the deal structure, and the third is those above the materiality threshold.